Claude Sonnet 5.6 (`claude-sonnet-5-6`) accepts just two model names in the array form of server-side refusal fallbacks: `claude-sonnet-5-5` and `claude-sonnet-5`. The array form is the variant in which the request states which model serves it after a decline. It is a beta, set on `client.Beta.Messages` in the Anthropic C# SDK, and is documented only for the Claude API and Claude Models on Google Cloud (Anthropic managed).

```csharp
Model = "claude-sonnet-5-6",
Fallbacks = new([new("claude-sonnet-5-5")]),
Betas = ["server-side-fallback-2026-07-01"],
```